A developer maintaining a Claude-based help desk for a game studio notices that an Anthropic-facing role has decrypt permission on the bucket key. He concludes that it can open the transcripts it stores and writes this into the team wiki.

The wiki entry is wrong. The role is the `transcripts` IAM role of Enterprise Frontier Safeguards customer-owned storage on Amazon S3, a beta feature that uses a bucket in your own cloud account. It does hold `kms:GenerateDataKey` and `kms:Decrypt` on the bucket's KMS key, yet it can't read a Transcript.

What Anthropic does through the role is write Transcripts under `transcripts/`. The role can also list their versions and permanently delete them. A corrected entry would say: writes Transcripts, can list and erase their versions, has no read access to them. The setup file from the Claude Console contains the full policy for checking.